**Q: We bank on Ramp. I believe the forecast can take our opening balance from there instead of asking me. Correct?**

Yes. According to the cash-flow-snapshot skill in Anthropic's small-business plugin, Ramp exposes business and treasury account balances with history. For an owner banking on Ramp, that turns "what's in the account right now" from a question into a sourced figure, which the skill describes as "the difference between a payroll answer and a payroll guess."

One caution comes with Ramp data. Reimbursements pulled from Ramp may also live in the owner's expense tool, Expensify, and the skill tells Claude to count them only once.